Programmatic tool calling on Claude Platform, which lets Claude call your tools from code it writes, is not eligible for zero data retention (ZDR). The reason lies in how it is built: the feature runs on code execution containers, and the data in those containers, including execution artifacts and outputs, is retained for up to 30 days.